**One request builder, several deployment targets**

A library that sends prompts to multiple Claude models or platforms cannot assume a request-level caching field is accepted everywhere. Some targets reject `cache_control` at the top level, and for them breakpoints must be set on content blocks only. For a conversation, that means marking the last block of the newest turn:

```json
messages[-1].content[-1].cache_control = {"type": "ephemeral"}
```

The capability to check for each target before sending the top-level field is automatic caching.